A newspaper's developer requests a credential limited to organization-level information on Claude Enterprise, assuming that nothing about individual journalists can come back through it, and plans to share it with a contractor building a settings overview.

That assumption is wrong for the `read:compliance_org_data` scope of a Compliance Access Key. In Claude's Compliance API the scope reads organization metadata and effective settings, but through the Admin API it also reads:

- the organization's plugins and plugin marketplaces,
- members' personal plugins and their files,
- the organization's connectors and members' connector requests (in beta).

These reads identify members. They carry user IDs, and some of them include names and email addresses. Anyone holding the key can therefore see member-identifying data even though `read:compliance_user_data` was never selected. Like every Compliance Access Key, this one belongs in a secrets manager and should be treated like a production database credential.